When placing a Claude Code configuration file, first decide whether it should affect one repository or all your projects. A file meant for every project goes in `~/.claude/`, which is called global scope. A file meant for one repository is project scope and normally goes in that repository's `.claude/` folder. Three project files break the pattern and belong at the root of the repository, beside `.claude/`: these are `.worktreeinclude`, `.mcp.json`, and `CLAUDE.md`.